A retired bus driver has taken up guitar and keeps getting stuck on one song because two of its chords are too hard for his fingers. He also drifts off the beat when he practices alone. He would like simpler ways to play those chords and something steady to keep time against.

Basic Music, a plugin listed in the Claude plugin marketplace on claude.com, covers both needs. Its listing offers easier chords with a capo, the clamp that fits across a guitar's neck, and it includes a metronome, which marks a regular beat. The plugin also provides chord shapes, tunings, strums and songs to play.

He can find the listing at https://claude.com/marketplace/plugins/basic-music. It shows Basic Music as Anthropic verified and names its maker as system operator.